The header `anthropic-version` selects the API version for a request to Anthropic's Compliance API. Give it an available version, such as `2026-10-21`, and include it every time so the same code works on every endpoint. This cURL call reads the most recent Activity Feed event, using a key with the `read:compliance_activities` scope:

```bash
curl --fail-with-body -sS \
  "https://api.anthropic.com/v1/compliance/activities?limit=1" \
  -H "x-api-key: $ANTHROPIC_COMPLIANCE_ACCESS_KEY" \
  -H "anthropic-version: 2026-10-21"
```